The `--scope` flag of Claude Code's `claude mcp add` command decides who can use a Model Context Protocol (MCP) server and where it is active. MCP servers supply Claude Code with tools beyond its built-in set, and `claude mcp add` records each server's details in a configuration file. The flag takes three values. `local`, which applies when the flag is omitted, keeps the server private to you and active only in the current project. `user` keeps it private but active in all your projects. `project` shares it with teammates.